**How can I tell that MCP tunnel setup finished on Docker Compose, and does it matter which host runs it? Claude Enterprise, fresh setup token in hand.**

The host matters: run setup only on the first host. On an added host, it can add a second certificate authority (CA) to the tunnel and replace that host's certificate. From the first host's deployment directory, run this and paste the token at the prompt:

```bash
(
  printf 'Setup token: '; read -rs API_TOKEN; echo
  export API_TOKEN
  docker compose run --rm -T -e API_TOKEN setup </dev/null
)
```

When setup succeeds, the log ends with `init completed successfully`. Keep `data/`, because setup keeps a CA that it finds there. On a research preview tunnel, this applies only on release 3.0.0 or later.